**Relative references in MCP skills**

A relative reference is a path written inside a skill, such as `references/checklist.md`. Clients of the Model Context Protocol (MCP) Skills extension resolve it against the skill's root directory. In the `code-review` skill, whose instructions are at `skill://code-review/SKILL.md`, that path becomes `skill://code-review/references/checklist.md`. The client then retrieves the supporting file with `resources/read` from the same server, since all skill reads use the originating server.